**A message thread belongs to its creator**

A message thread (beta), the short-lived conversation that the Claude Messages API stores between turns, can be continued only by the identity that created it. A continue request from a different organization, workspace, user or service account is one cause of the 404 `thread_not_found` error, which does not state its reason. Use the same API key and the same workspace for all of a thread's requests. On Claude Platform on AWS, use the same IAM role or user throughout.